Fatima builds tools for a real-estate agency. On a listings site, her agent sometimes needs to press an ordinary button and sometimes a spot on a map, and she wants to know how a click says where it should land.

In the Claude Messages API browser toolset, a `BrowserClickTarget` takes one of two forms. A `BrowserRefTarget` names an element by a reference from a prior `read_page` or `find` result. A `BrowserCoordinateTarget` names a point in the viewport:

```json
{ "type": "coordinate", "x": 640, "y": 380 }
```

Here `x` counts pixels from the left edge of the viewport and `y` counts pixels from the top edge. Both have a minimum of 0. The point is in the same frame as a full-viewport screenshot, so a location seen on the map in such a capture translates directly into `x` and `y`.